An investigator in a bank's financial crime unit assumes that AI support tools stop at simple account questions. He asks whether any of them reach toward the heavier casework that lands on his desk.

Anthropic's case study on Gradient Labs addresses this. It states that, with Claude as its core AI foundation, Gradient Labs can tackle advanced customer operations use cases, and it names money laundering and fraud investigations as examples. Gradient Labs builds an AI platform for financial institutions that follows standard operating procedures, the multi-step processes required in financial services. The case study adds that the company continues refining the platform to handle complex scenarios while maintaining the regulatory compliance and quality standards that financial services demand. The statement concerns what Gradient Labs can take on.